After granting a bot access to a workspace, Ingrid's onboarding tool prints only "done". Her teammates at the design agency want the confirmation to show which account, workspace and role were involved.

The response already carries those details. The Claude API's beta Create Service Account Workspace Member endpoint (`POST /v1/organizations/workspaces/{workspace_id}/service_accounts`) returns a `BetaServiceAccountWorkspaceMember` object. An example 200 response, with placeholder IDs, looks like this:

```json
{
  "created_by_actor_id": "created_by_actor_id",
  "implicit": true,
  "service_account_id": "service_account_id",
  "type": "service_account_workspace_member",
  "workspace_id": "workspace_id",
  "workspace_role": "workspace_admin"
}
```

Ingrid prints `service_account_id`, `workspace_id` and `workspace_role` in her confirmation message. The example also includes `created_by_actor_id`, `implicit` (shown as `true`) and a `type` of `"service_account_workspace_member"`. Making the call takes an OAuth access token with the `org:admin` scope, and Admin API keys are not accepted.